**Hoping a very long crawl escapes the clock**

An SEO product's agent on Claude Managed Agents crawls large sites, and the biggest crawls hit the tool call's time limit. The developer reasons that if the agent no longer blocks on the call, the limit might stop applying.

Async tools don't remove it. This beta feature, available on select models with the header `managed-agents-2026-04-01`, lets the agent keep working and respond to messages while a script waits for the tool's result. Each call still keeps its time limit. The one exception is a call that runs as an MCP Task.

Setting `async_tools` to `{"type": "enabled"}` when creating the session therefore keeps the agent responsive during a crawl, but the crawl must still fit within its call's time limit unless it runs as an MCP Task.